**Q: So if a takedown is costing my channel money, that's grounds enough to counter-notice, isn't it?**

No, lost income is not the test. The takedown skill in Anthropic's claude-for-legal ip-legal plugin identifies the statutory test for a DMCA §512(g)(3) counter-notice as a good-faith belief that the material was removed by mistake or misidentification. The skill gives reasons that can support such a belief: the use is licensed, the use is fair use, the material is not actually infringing, or the sender doesn't own the work. You state that belief under penalty of perjury. The skill does not decide fair use for you; it flags that call for an attorney.